**Could someone list the tools a Claude Managed Agents agent gets out of the box? Also, if one of them is slow, am I locked out of the conversation until it returns?**

The built-in set is called the agent toolset, and the agent uses it in its sandbox. It has eight tools: bash, read, write, edit, glob, grep, web fetch and web search.

A slow call doesn't have to lock you out. Async tools in Claude Managed Agents let the agent keep working while its tool calls run, and they let it respond to your messages during that time as well. With async tools, a lengthy call can still be in progress while the agent moves on with other work or answers a question you just sent.